**We expect to have two MCP tunnels on Claude Platform. Can one set of containers handle both, and what about redundancy?**

Plan on a separate set for each tunnel. The unit you deploy in this research preview feature is the tunnel stack: two containers inside your network, the proxy (Anthropic's routing component) and cloudflared (the connector that dials out). One stack serves one tunnel, so two tunnels take two stacks.

For redundancy, a stack can be replicated across hosts for availability.

If you choose programmatic access, where credentials are provisioned automatically instead of copied by hand, the setup component also runs alongside the stack to provision them. You may see the stack called "the tunnel deployment" or "your deployment".